Handwritten intake forms reach Alma, a billing clerk, with provider numbers that are sometimes smudged or a digit short. She only wants a quick test of whether a number is well formed before she types it into a claim.

The `npi_validate` tool of Claude's NPI Registry connector does this check. A National Provider Identifier (NPI) is the unique 10-digit number for covered US healthcare providers, and `npi_validate` tests two things about it: the format and the Luhn check digit. The validation is instant and local, performed without making an API call to the CMS registry. Alma can paste a number and ask Claude whether the NPI is valid. When she also needs to know whom the number belongs to, the connector's `npi_lookup` tool retrieves the provider record by NPI number.